**`refusing to apply`: the exit message for outside changes**

`refusing to apply` is what `ant apply` (`ant` CLI 1.30.0 or later) exits with when a tracked Claude API resource was edited, archived, or deleted outside the project's files, for example in the Claude Console. The plan printed before it closes with `This plan cannot be applied:` and the reason. Passing `--force` overrides the refusal by overwriting the edit or creating a replacement resource. Find out first whether anyone made other changes, since the flag overwrites those as well.